Two weeks remain before a podcast-transcript summarizer moves to a current Claude model, and its developer wants lower bills without worse summaries. She has an eval and three candidate models. Her plan is to polish the prompt now and pick the model afterward.

An eval-driven cost-reduction search on Claude Platform runs those jobs in the opposite order. She first compares model and effort combinations on her eval and freezes one model. Only then does she hillclimb the prompt, which means editing it in rounds and scoring each edit against the eval. The reason is that prompt wins do not transfer across models. An edit that helps one candidate says little about the others, so a climb done before the model is frozen is wasted.